**Q: Getting undefined type errors just from including Zoom Meeting SDK headers on Linux. Why?**

Some of the SDK's headers don't include the headers they depend on, so the order of your includes matters. The Meeting SDK Linux reference in the partner-built Zoom plugin (anthropics/knowledge-work-plugins) recommends two steps.

First, put standard includes such as `<ctime>` and `<cstdint>` ahead of any SDK header:

```cpp
#include <ctime>
#include <cstdint>
```

Second, include related SDK headers in dependency order. The reference's example is to include `meeting_audio_interface.h` before `meeting_participants_ctrl_interface.h`.